To look up the names of every claude.ai project for November 2026 through the Claude Enterprise Analytics API, give December 1 as the end of the range. Ending on November 30 would drop that last day, because the end date isn't included. On both Get Chat Project Usage and Get Project Usage, the parameters that carry the range are `starting_date` and `ending_date`, and the values for the full month are `2026-11-01` and `2026-12-01` respectively.